**Disable** and **Remove** or **Delete** are the controls for turning off or getting rid of a plugin made with **Create with Claude** in claude.ai or the Claude desktop app. First open the plugin from the your plugins page. To disable it, turn off its toggle or select **Disable** in its menu, whichever the page shows. To delete it from your account, open the menu and select **Remove** or **Delete**, whichever label the menu displays.